**Zomato MCP server: discovery, menus and carts**

The Zomato MCP server is the integration that brings the Zomato food ordering and delivery service into Claude. Its Claude marketplace listing describes three things a user can do before placing an order. A user can discover nearby restaurants based on personal taste, browse menus that show up-to-date pricing and ratings, and build a cart, which the listing says can be done in seconds.